**Pasting a link to a page made on claude.ai**

A product manager built a mock-up on claude.ai and sent the link to an engineer. The engineer pastes it into Claude Code and asks Claude to look at it. Watching the tool calls, she expects an ordinary web fetch and sees a different tool being used.

The link points to an artifact, and Claude Code 2.1.277 improved how artifact links are handled. Claude reads claude.ai artifact links with the Artifact tool instead of WebFetch.

One condition applies: the Artifact tool has to be available. In her session it is, which explains what she saw. If she checks the behavior on another setup, she should confirm that the version is 2.1.277 or later and that the Artifact tool is available there.